**Per-request values to look for in prompt assembly**

Per-request values are strings computed afresh each time a harness builds `system` or the first user message of a Claude API request. On preserved thinking models such as Claude Mythos 5.2, a value that changes there edits content that earlier `thinking` blocks were signed against. The ones to look for:

- date or time, working directory, git status
- an account or user line
- memory or instruction files re-read from disk
- feature flags
- model or client version strings
- a token or turn counter